Two offerings put Claude on Google Cloud, and the difference is who runs them. When Google runs it, the offering is Vertex AI, which Anthropic's docs label "Claude Models on Google Cloud (Google managed)". When Anthropic is the operator, the name is Claude Models on Google Cloud (Anthropic managed). Before checking whether a feature is supported, a developer should establish which of the two is in use, because Vertex AI availability information doesn't carry over to the Anthropic-operated one.